**A new `type` on one setting in a `multiagent_20261001` block**

`type`, when it changes on a single setting, swaps out that setting completely. In Claude Managed Agents (beta), an update to an agent's `multiagent` block (its configuration for handing work to other agents) merges with the stored block if both use `multiagent_20261001`. A setting that arrives with a different `type` is an exception to the merge. Sending this value is one example:

```json
{"type": "disabled"}
```

The stored setting is replaced, and any fields that the new value omits take their defaults instead of their earlier values.